Kwame, a paralegal, hit his daily usage cap in Claude Desktop on 3P one evening and expected a fresh allowance at midnight. At 12:30 he was still blocked, and he asked his admin why.

The window length comes from `inferenceTokenWindowHours` ("Token cap window", since version 1.2581.0), an integer from 1 to 720 hours used together with `inferenceMaxTokensPerWindow`, the per-user token cap. The count resets to zero when a window ends, but windows are not tied to the clock. Each person's window begins the first time they use the app after their previous window ended. If Kwame's 24-hour window opened at 2 p.m., it closes at 2 p.m. the following day, and the next one starts whenever he next uses the app. A value of 24 therefore does not mean midnight to midnight.